Comparing cost figures across two model versions is simpler when both use the same token rates. One such pair appears in Anthropic's cost-optimization guide for Claude Platform, where a million input tokens are counted as $2 USD and a million output tokens as $10 USD for both models. The pair is Claude Sonnet 5 and, in the benchmark runs dated September 24, 2026, Claude Sonnet 5.5.